An agency developer has been hired to create an online shop for a ceramics maker and is drafting one enormous prompt for Claude Code. Anthropic's agentic coding guide advises breaking complex tasks into focused commands, each with a single, clear objective. In place of "build a complete e-commerce system," it gives a sequence: "Create the database schema," then "implement product catalog API," then "add shopping cart functionality." Within a feature, the guide recommends incremental refinement, which means starting with basic functionality and improving it iteratively. For the shop's login, that would be "Create a simple user login form" followed by "add input validation" and then "implement password strength requirements". The guide says this builds better results than trying to specify everything upfront.